**Handing a computed value back to Claude from a TypeScript tool**

Once a custom tool in the Claude Agent SDK has finished its work without error, the answer has to travel back to Claude. A unit converter, for instance, composes a string from the input value, the source unit, the converted number and the target unit. The handler wraps that string in a text block and returns an object whose `content` array lists the block.

```typescript
return {
  content: [{
    type: "text",
    text: `${args.value} ${args.from_unit} = ${result.toFixed(4)} ${args.to_unit}`
  }]
};
```

Here `args` holds the tool's arguments and `result` is the converted number.